**Q: Am I right that the math-olympiad plugin distrusts the neat symmetric construction when an answer might involve √n?**

A: Yes. The solver heuristics file in Anthropic's math-olympiad plugin says answers involving √n or log n often come from a structure that is not the symmetric one. The diagonal, the identity or the "natural" choice frequently gives the worst case, because it clusters the constraint and prevents large substructures.

Pure-reasoning solvers are told to try deliberately breaking the symmetry before claiming it is optimal: spread the gaps out in grid or covering problems, or consider extremal sequences that are not constant or linear. Deep-mode agents are told to brute-force n=3..8 before theorizing. If the formula that fits is n+c√n instead of cn, the structure has √n-sized blocks.